A bioinformatician at a core facility dreads long analysis jobs. She reloads data between steps, checks every intermediate output by hand, and hesitates to try a second method because it might disturb the first.

Anthropic's Claude Science product guide says plainly that "Analysis is where most of the toil lives." For the stage it calls "Analyze," the guide says Claude Science runs end-to-end pipelines and names three features, each of which lines up with one of her complaints. Kernels, the running processes that execute code and hold its state, persist. Agents QC their own outputs, meaning they run quality control on what they produce. Branching is available for alternative approaches, so a second method can be pursued as its own branch.